Claude Opus 4.5 (`claude-opus-4-5-20251101`) and Claude Haiku 4.5 (`claude-haiku-4-5-20251001`) support interleaved thinking, which is reasoning between tool calls, under a condition. These two models interleave only with extended thinking, which is deprecated, together with the beta. The beta header is `interleaved-thinking-2025-05-14`. The condition applies on the Claude API and on every other platform that offers interleaved thinking, including Amazon Bedrock and Microsoft Foundry.